`VirtualMic`, the virtual microphone example in the Zoom plugin's Linux Video SDK guide, streams 16-bit PCM audio at 32000 Hz from `onMicStartSend`. It computes `chunkSize = sampleRate * 2 / 100`, where 2 is the bytes per 16-bit sample, giving 10 ms chunks. Each chunk goes out through `sender_->Send`, followed by a 10 millisecond sleep.

```cpp
void onMicStartSend() override {
    char* audioBuffer = LoadPCMAudio("audio.pcm");
    int length = GetAudioLength();
    int sampleRate = 32000;
    
    int chunkSize = sampleRate * 2 / 100;  // 10ms chunks (16-bit = 2 bytes)
    for (int offset = 0; offset < length; offset += chunkSize) {
        sender_->Send(audioBuffer + offset, chunkSize, sampleRate);
        std::this_thread::sleep_for(std::chrono::milliseconds(10));
    }
}
```